**We skipped the encryption key. What do we send for it when saving EFS storage?**

*Hi all! We're a small platform putting Claude models on Google Cloud behind Enterprise Frontier Safeguards. I'm collecting inputs for the data controls API and I'm stuck on the key part.*

Send nothing for it. Without a key of your own, you leave the customer-managed encryption key (CMEK) settings out of the call.

The data controls API is how Anthropic learns which buckets and keys to use for Enterprise Frontier Safeguards (EFS, in beta, or Preview on Google Cloud). It accepts three inputs:

- The number of the project that calls Claude.
- The bucket name and project number for each region, both found in Terraform's output.
- The key ID for each region, which applies only if you created a key.

Gather the first two and you're ready.